**The report builder in `/claude-api hillclimb`**

The report builder is the script that turns a hill-climbing run into an HTML report. Hill-climbing, started with `/claude-api hillclimb` in the claude-api skill, improves a Claude-powered app by repeatedly running a fixed eval, reading the failures and changing the codebase. Every round, alongside the update to the status table of per-round scores, the builder is run again on the flow directory `.claude/hillclimb/<flow>/`. The regenerated report lets the user drill into the results visually.